**The 100-route maximum**

The route maximum for a tunnel client in a Claude Enterprise MCP tunnel is 100. A route maps a name to an internal server. Going past the maximum does not merely drop the extra entries: with more than 100 routes the tunnel client can't connect, and every one of its routes stops working, including those that were in place before. Count the existing routes before adding one to a large configuration.